**Receiving commands and chat in a Zoom Video SDK app on Windows**

Whether the command channel connected is reported as a single boolean, in `onCommandChannelConnectResult(bool isSuccess)`, and each incoming command arrives with its sender in `onCommandReceived(IZoomVideoSDKUser* sender, const zchar_t* strCmd)`. Chat is handled by three separate methods of the Zoom Video SDK's `IZoomVideoSDKDelegate`. A new message triggers `onChatNewMessageNotify`, a privilege change triggers `onChatPrivilegeChanged`, and a deletion triggers the method below.

```cpp
void onChatMsgDeleteNotification(IZoomVideoSDKChatHelper* helper,
                                 const zchar_t* msgID,
                                 ZoomVideoSDKChatMessageDeleteType deleteBy) override {
    // Called when chat message deleted
}
```